**Q: Could someone show a working pair of provider blocks? One should follow whatever CI or my laptop supplies, and the other should stay locked to our research login.**

Here is that pair for Anthropic's Terraform provider on the Claude API:

```hcl
provider "anthropic" {
  organization_id = var.organization_id
}

provider "anthropic" {
  alias           = "research"
  organization_id = var.research_organization_id
  profile         = "research"
}
```

The first block takes what the environment provides, such as a federation profile named in `ANTHROPIC_PROFILE` or the active `ant auth login` profile. The second uses only the research profile, which here belongs to a different organization. Each further identity gets its own aliased block.

Note that `ant auth login --profile research` makes research the active profile, which the first block can then pick up. Switch back with `ant profile activate default`.